A developer advocate expects to adjust his charts many times before a talk, and he may add another model later, so he does not want each change to trigger paid runs. The sweep guide in the eval-audit-and-sweep skill ("Picking the Right Model" workshop, Code with Claude) says it usually pays to keep the runner and the plotter as two separate scripts. The runner takes a trial identifier, for which an environment variable is fine, and writes one `sweep_results_<trial>.json` per trial. It is safe to re-invoke because completed cells, the model-and-setting combinations already run, are skipped. The plotter globs those JSON files, averages across trials and draws. Plot iterations then cost nothing, and adding or swapping a model reruns only the missing cells.